Priya leads a small engineering team at a logistics startup. She wants checks on code quality and security to happen while her developers work, and she is browsing the claude.com marketplace for something that covers more than one kind of check.

One listing there is Qodo Skills, a plugin. Its listing describes it as "AI agents that integrate code quality, testing, security, and compliance checks into your SDLC." SDLC stands for software development lifecycle, the stages that software passes through as it is written, reviewed and released.

The description names four kinds of checks: code quality, testing, security and compliance. The first and third match what Priya was looking for. In practice, the plugin links Claude Code to the Qodo platform and includes two core skills, get-qodo-rules and qodo-pr-resolver.